Half the Claude API keys at Mateo's accounting software startup are called things like "test2", and he keeps a spreadsheet that records what each one is really for. He would rather the names said it themselves.

Renaming is done with Update API Key, a beta endpoint of the Claude API. Mateo sends the `name` body parameter to `POST /v1/organizations/api_keys/{api_key_id}`, with the key's ID in the path. The name is a string of at least 1 and at most 500 characters, so an empty string is too short and a long description has to stay within 500.

```bash
curl https://api.anthropic.com/v1/organizations/api_keys/$API_KEY_ID \
    -H 'Content-Type: application/json' \
    -H 'anthropic-version: 2026-10-21' \
    -H "Authorization: Bearer $ANTHROPIC_API_KEY" \
    -d '{"name": "Invoice parser, production"}'
```

With descriptive names on the keys, his spreadsheet is no longer needed for this.